**I'm new to this. I pulled numbers from the Claude for Government tenant Analytics page this morning, and now the same days show slightly higher totals. Did I do something wrong?**

Probably not. The figures on the **Analytics** page (beta) in the tenant admin portal include today's usage, and they run one to two hours behind. They can also still rise later, so the same days can show higher numbers when you load them a second time.

For that reason, keep the CSV files that you report from. A saved file shows the figures as they were when you downloaded them, which a later reload of the page might not reproduce.